Pull-request review guards almost every setting at a warehouse scheduling vendor. Its infrastructure developer wants the same for Claude's GitHub access in Slack: one reviewed file, pushed on merge, with no other way in.

Keeping a version-controlled list is a supported use of the Claude Tag API (beta, Claude Enterprise organizations only). The push updates a Claude Tag Bundle, which holds a write access list and a read-only list of repositories. Exclusivity isn't available, though. The lists can't be locked, people can edit them in claude.ai, and the later change wins, whichever side makes it.

So a claude.ai edit after a merge takes effect, and the next push removes any repository missing from a list it sends, including one added in claude.ai. He should also refresh stored names from a new read first, because a renamed repository's former name can grant access to a different repository that took the name.